The volunteer chair of a library board must organize interviews for a new branch director. She has a list of questions on a notepad and suspects that a proper plan needs more than that, but she does not know which pieces are missing.

The interview-prep skill in Anthropic's human-resources plugin, found in the GitHub repository anthropics/knowledge-work-plugins, lists four components of an interview plan: role competencies, a question bank, a scorecard and a debrief template. Role competencies are the 4-6 key abilities defined for the job. The question bank holds questions for each competency. The scorecard rates each competency on a consistent 1-4 scale. The debrief template is a structured format in which interviewers share findings and make a decision.

Her notepad is a start on the question bank alone, so three components remain to be written.